The Copilot Money connector comes with a Copilot Money subscription at no extra cost. Copilot Money is a personal finance app for tracking spending, budgets, investments, and net worth, and the connector is what lets a user ask Claude questions answered from their own data in that app. Copilot Money states the pricing in its Claude marketplace listing: the connector is included with the subscription.